A farm-equipment support bot uses `AnthropicAWS` from Anthropic's Python SDK v2. Its setup code passes both `api_key` and `auth_token`, and the developer, having seen the plain client reject that pair, takes the lack of an error as proof that the token is being used.

The plain client does refuse two credentials:

```python
client = Anthropic(api_key=key, auth_token=token)  # raises ValueError
```

Platform clients in the Python SDK v2 keep their own credential rules, however. `AnthropicAWS` accepts `auth_token` next to `api_key` without raising anything, and the credential it sends is the key. In this version, the `api_key` of `AnthropicAWS` goes out as `Authorization: Bearer <key>`.

The bot's requests are therefore authenticated with the API key. If that is what the developer intends, the `auth_token` argument can be removed from the constructor call to reflect what is sent.